**Claude Managed Agents: four security principles**

Claude Managed Agents was designed by Anthropic around four security principles:

1. The brain and the hands are split: the harness that calls Claude is separate from the sandbox where the agent's code runs.
2. Credentials stay out of the sandbox.
3. Network access can be limited.
4. Every session leaves a full record.

Anthropic says these apply whether it hosts everything, the customer hosts just the sandbox, or the customer hosts the whole service.